SAML configuration for Claude in PingOne exchanges details in both directions between PingOne and the WorkOS setup flow in Claude's Identity and access settings. The admin chooses "Manually Enter" in PingOne and provides the SP (service provider) details from the WorkOS flow, namely the ACS URL and Entity ID. Next, the admin downloads the PingOne IdP (identity provider) metadata and uploads it in the WorkOS flow when prompted.